Each of the three permission policies in Claude Managed Agents (beta), the settings that control which tool calls run, has its own use. `auto` suits most tools: the server allows, denies, or asks you about a call. `always_ask` is the choice when a person must approve each call, since `auto` can run a call without approval. `always_allow` runs calls without a check, so on an MCP server it belongs only where you trust that server. On Amazon Bedrock, some permission behavior works differently.